The Spend Limits API handles control of spending in a Claude Enterprise organization. An admin uses it for three jobs: setting a cap on an individual member's spend, seeing which level a member's cap is inherited from, and reviewing or acting on members' requests for a higher cap. Reporting is a separate job. Usage and cost broken down per user or per time bucket come from the Analytics APIs or the Usage and Cost Analytics API.